**Q: Did Palo Alto Networks just go with Claude by default, without comparing alternatives?**

No, the choice followed a comparison. The Claude Platform case study reports that the team led by Gunjan Patel, Director of Engineering at Palo Alto Networks, evaluated multiple AI solutions before selecting Claude on Google Cloud. One of the key reasons was coding ability: in the team's evaluation, Claude consistently showed superior performance in coding tasks while keeping accuracy and security standards high. That finding describes this one company's evaluation as the case study reports it. Coding performance was one of several reasons, and Patel also cited Anthropic's attention to safety and security and the advantages of Google Cloud.